**Who else reads what you type into a shared tool**

Marek volunteers at a community theater. The stage manager sent around a props tracker made in Claude, and it has a notes field. Marek is about to type in the code for the storage shed, assuming his entries stay on his own screen.

They might not. Some Claude artifacts use shared storage, which means they save information that everyone who opens the artifact can see. Items in a shared tracker are a typical case: what one person adds is visible to the others.

Before entering sensitive information into any Claude artifact, check whether it uses shared storage. If the props tracker does, the shed code would be visible to the other people who open it, and Marek should pass it to the stage manager another way.